A scheduling company already offers a connector in Anthropic's directory and is now building a Claude plugin around the same server. Its developer, Henrik, is tempted to give the plugin a fresh address, but he worries that existing customers will see every tool twice.

He should reuse the listed address. A plugin names its remote MCP server, the server that gives Claude a product's tools, by URL in `.mcp.json` at the plugin root. When that server is already listed in the directory, the plugin should use the same URL, so someone who has both the connector and the plugin sees one set of tools rather than two.

If the listed URL is `https://mcp.example.com/mcp`, the file reads:

```json
{
  "mcpServers": {
    "scheduling": {
      "type": "http",
      "url": "https://mcp.example.com/mcp"
    }
  }
}
```